Iterating on a Claude-powered app takes two pieces of information up front: what to type to get a score, and where to find the results for each individual case afterwards. Both belong to one artifact, a command-line program that puts the app through an unchanging set of prompts and prints a score at the end. That program is the eval script, and the `/claude-api hillclimb` flow asks the developer for its command and its per-case output location in Step 0.